**RBAC Groups endpoints in the Claude API (beta)**

The RBAC Groups endpoints are part of the Claude API's beta organization API and share the base path `/v1/organizations/rbac_groups`. An RBAC Group is a group in a Claude Enterprise tenant that has Users as members. Five endpoints act on the groups themselves: create, list, get, update and delete. Three more act on a group's membership: list members, add a member and remove a member.

```
/v1/organizations/rbac_groups
/v1/organizations/rbac_groups/{rbac_group_id}
/v1/organizations/rbac_groups/{rbac_group_id}/members
/v1/organizations/rbac_groups/{rbac_group_id}/members/{user_id}
```